Summarizing a batch of 1,000 sublease agreements, each 300,000 characters or 108,000 input tokens long, is estimated to cost $556.00 USD on Claude Opus 5.5. Input accounts for $432.00 of that and output for $124.00. Moving the same batch to Claude Haiku 5.5 brings the estimate to $61.75 USD, made up of $54.00 for input and $7.75 for output. That lower total already reflects the long-prompt prices that Claude Haiku 5.5 charges when a prompt passes 100,000 tokens.